Picking a setting for a Claude Fable 5 workload begins with asking what kind of work it is. Most tasks belong at `high`, the recommended default. A workload whose results are most sensitive to model capability moves up to `xhigh`, and routine jobs move down to `medium` or `low`. The control being adjusted is effort, which is the primary way to balance cost, latency and intelligence on Claude Fable 5.